**We call `anthropic.NewClient()` in Go with zero options. Will v2 pick a different credential from the machine than v1 did?**

The lookup order is unchanged. With no credential option passed, the Anthropic Go SDK v2 uses the first of these that is set, exactly as v1 ordered them: `ANTHROPIC_API_KEY`, `ANTHROPIC_AUTH_TOKEN`, `ANTHROPIC_PROFILE`, the workload identity federation variables, and then the active profile on disk. Check machines where both `ANTHROPIC_API_KEY` and `ANTHROPIC_AUTH_TOKEN` are set. A v2 client holds one credential, so it takes the key, which comes first, and the SDK logs a warning once.